**Attaching an incident channel to on-call before anyone uses Claude**

Timing affects how Claude begins in a Slack channel with no stored Claude Tag reply mode (`reply_mode` is `null` in the beta, Enterprise-only Claude Tag API). A channel with no on-call attachment and no unstored choice made in Slack gets `automatic`. A channel that someone attached to an on-call setup ahead of Claude's first use can instead begin in a mode where Claude doesn't stop reading on its own. Whoever attached it can choose differently. That mode is `always_awake`.